**What problem is interleaved thinking supposed to fix? My Claude agent already thinks before it starts.**

Thinking before the start produces a plan made without any tool results. The risk is an agent that keeps following that opening plan whatever its tools report. Interleaved thinking, which is reasoning between tool calls, lets a supported model such as Claude Opus 5.6 think again after each result and adjust the plan to what it found.

Suppose an inventory agent fetches a product record and sees sales rising week over week. It can reconsider its estimate at that point, before the next lookup. The feature matters when the next step depends on what a tool returns. It comes with adaptive thinking, on by default in the Messages API and always on in Managed Agents.